`session_thread_id` narrows a `user.interrupt` to a single thread of a multiagent Claude Managed Agents session. Leaving it out does not default to the primary thread alone. The TypeScript SDK call below carries no thread ID, so it interrupts every non-archived thread, the primary included:

```ts
await client.beta.sessions.events.send(sessionId, {
  events: [{ type: 'user.interrupt' }],
});
```

Pass `session_thread_id` when just one thread should stop. While all threads are paused at the session's budget cap, an interrupt is accepted and ignored.